**I've run growth teams for years and I'm wary of tools that hand me forty ideas and no order. What am I supposed to walk away with after using the Marketing Brain plugin for Claude?**

Three things, according to Poptin, which publishes Marketing Brain - SaaS, eCommerce & Sales in the Claude marketplace. Its listing says: "Leave with one priority, what to skip, and a test you can measure." The first is a single priority. The second is an indication of what to leave undone, and the third is a test whose result you can measure. This is Poptin's own description of the outcome. The plugin's advice comes through two AI-simulated founder perspectives inspired by the public work of Tomer Aharon and Gal Dubinski, who don't participate themselves.